A contractor joins a drone-mapping company to help with its survey-processing agents, which run on the company's own servers. He opens the setup page for self-hosted Claude Managed Agents, sees a notice about requesting access, and starts hunting for a sign-up form.

There are two routes, depending on the organization. If no organization he belongs to has access yet, access to self-hosted Claude Managed Agents is requested by contacting the company's Anthropic account team.

If he is a member of a Claude Console organization that already has access, no new request is needed. He signs in to the Claude Console at platform.claude.com, switches to that organization, and reloads the page he was reading. The switch matters for a contractor who belongs to several organizations, because it has to be the one that holds the access. Since the drone company already runs the product, this second route is the one to try first.